A company sells a writing workspace to marketing agencies, with Claude built in for their staff. It has a legacy zero data retention (Legacy ZDR) arrangement and wants to offer Claude Opus 5.6 without turning on the 30-day retention that this Covered Model otherwise requires.

Because the company runs a platform that offers Claude to its own customers, it has two things to do. It asks its Anthropic account team to confirm eligibility, and it accepts the Platform Zero Data Retention terms. The second step is unnecessary if terms it signed earlier already cover the model.

One more exception exists. If the account team confirms that the company has only non-promptable offerings, those offerings don't need the Platform Zero Data Retention terms. That finding has to be confirmed by the account team. These rules don't apply to requests that use Enterprise Frontier Safeguards or to apps that use App Attest.